**Q: Claude Desktop via Google Cloud: inference happens in our cloud and chat history stays local, right?**

Yes, on both counts. According to Anthropic's June 22, 2026, announcement, when Claude Desktop is used through AWS, Google Cloud, or Microsoft Foundry, inference runs on your cloud in the regions that you configure, and conversation history is stored locally. Two further controls sit with you as the customer. You control the endpoints that data connectors reach, and you control the aggregated telemetry that Anthropic receives. The same arrangement applies on all three cloud platforms, not only Google Cloud.